A hiker asks a trail-planning assistant a second question moments after the first, and the developer wants to know what healthy usage numbers look like for that call.

The assistant uses prompt caching on the Claude Messages API with `claude-opus-5-6` and four `cache_control` breakpoints: tools, instructions, RAG documents (retrieved trail guides) and conversation history. The follow-up adds only a new user message, and the fourth breakpoint moves onto it:

```json
{
  "role": "user",
  "content": [{
    "type": "text",
    "text": "Is there water near the second campsite?",
    "cache_control": {"type": "ephemeral"}
  }]
}
```

Within the cache lifetime, `cache_read_input_tokens` covers everything previously cached: tools, instructions, RAG documents and the previous conversation. `cache_creation_input_tokens` covers only the new conversation segment, which is the previous assistant turn plus the new user message. `input_tokens` stays near 0, since it counts tokens after the final breakpoint. These figures assume that no earlier content was edited.